**Q: OK, I've got Claude Code running and I'm staring at an empty prompt. Honestly no idea what to give it. What's a sensible first thing to try?**

Pick a bug that you've been putting off because it's tedious. A flaky test, one that passes on some runs and fails on others, is a good candidate. Describe it to Claude Code in plain words and name the real file:

```
the test in [file] is flaky — figure out why.
```

Swap `[file]` for the actual path from your codebase, for instance `auth_test.go`. Claude Code can then read the files in your working directory and investigate, and permission prompts gate any edits or shell commands it wants to make along the way.